# Comparing the reply templates in /draft-response

The customer-support plugin in Anthropic's knowledge-work-plugins GitHub repository has a skill called /draft-response, which drafts customer-facing messages. Among its fill-in templates are four for recurring situations: a billing or account issue, a feature request the company won't build, an outage or incident, and a follow-up after a customer has gone silent. The billing, feature-request and silence templates are compared below.

| Template | How it opens | What the body carries | How it ends |
|---|---|---|---|
| Billing or account issue | Recognizes that billing issues need prompt attention | A clear factual account of what happened, the impact on the account (charges, access), and the fixing actions with a timeline | An apology and an invitation to ask about the account |
| Feature request you won't build | Recognizes why the capability would be valuable for the customer's use case | A statement that it isn't planned in the near term, an honest and respectful primary reason, and alternatives or workarounds | A note that the request is documented in the feedback system, and a question about whether any alternative would work |
| Following up after silence | Names what was sent and the date it was sent | A brief reminder of what is needed or offered | An invitation to name a better time if now isn't good |

The billing template is the only one of these three with a branch. When the fix is immediate, it says the issue has been corrected and gives the timeframe in which the change should appear. When investigation is needed, it says the matter is going to the billing team and promises an update by a specific date.

For the declined feature request, the template suggests two sample reasons: the feature serves a narrow use case, or it conflicts with the architecture direction.